Inference hooks are meant for security, legal, and compliance teams at Claude Enterprise organizations, and so is the Compliance API. The two features give those teams different capabilities. Inference hooks allow or deny governed requests (the inference requests behind a user's conversation or session) before the model runs, while the Compliance API retrieves records for audit and export later. Claude Platform organizations, which have API access through the Platform, are out of scope for Inference hooks.